Four nested schema entries among the scope and source variants have no attributes listed beneath them: `items.scope.organization`, `items.scope.usage_tier`, `items.source.organization` and `items.source.usage_tier`. They cover two variants, `organization` and `usage_tier`, each appearing under two parent attributes. By contrast, a variant such as `user` exposes a `user_id` String. These empty entries come from the schema of `anthropic_effective_spend_limits`, a data source in the beta Anthropic Terraform provider.